**How to Get a Moving Background in Claude Desktop with Backdrop**

Backdrop, a plugin from BasaltLabs in the Claude marketplace, puts an animated background behind the chat in the Code tab of Claude Desktop. These steps follow what its marketplace listing describes.

1. **Check who made it.** The listing gives Backdrop the "Verified" developer tier. In the Claude marketplace, that tier marks plugins whose developers have had their identity verified by Anthropic.
2. **See what comes with it.** The plugin's list of included components has one entry, a file named register.tsx, which is labeled as a hook.
3. **Pick a background.** Look through Backdrop's gallery of animated backgrounds and settle on the one you want.
4. **Paste its command.** Take the command for the background you picked and paste it.
5. **Look in the Code tab.** The animation now moves behind your chat there. The Code tab of Claude Desktop is the location that the listing names for the effect.

**If you would rather design your own**

You are not limited to the backgrounds already in the gallery. Backdrop also lets you make an animated background yourself, and the listing states that doing so is free. After making one, you can share it.